Setting a free/busy event on a Zoom workspace calendar requires `workspace:write:workspace:admin`, and reading one requires `workspace:read:workspace:admin`. Finding workspaces that were released on timeout falls outside the `workspace:` prefix altogether. In the granular-scopes reference of the Zoom plugin (Anthropic's knowledge-work-plugins repository), the Zoom Rooms OAuth scope `zoom_rooms:read:list_release_infos:admin` is the one assigned to List released workspaces by timeout.